Upgrading a Claude account to Team in place results in a refund of pay-as-you-go credits. So does moving a personal account to an organization, for example with Bring what you can, closing it with Start fresh, or having it close at a domain claim deadline. Two conditions limit these refunds of usage credits: they cover credits bought directly from Anthropic, and they never include credits already used. An ordinary cancellation or account deletion doesn't bring a refund.